**No Anthropic backup of add-in history**

A user who loses local add-in data cannot get it back from Anthropic, which makes no backup of it and has no way to restore it into the add-in. The data in question covers five kinds: settings, memory, MCP registrations, uploaded skills and chat history. All of it lives on the user's own machine, in browser storage. Anthropic's `claude-for-msft-365-install` README states this about the Claude Office add-in.